Claude Code on the web is a way to delegate coding tasks to Claude directly from a browser. Anthropic introduced it on October 20, 2025. At launch it was a beta, offered as a research preview, and the users who could access it were those on the Pro and Max plans. The feature was later renamed cloud sessions, according to an update that Anthropic dated September 23, 2026.